**Moving or resizing a shrunken pane in the Code tab**

If a small pane in Claude Desktop's Code tab won't move or change size, it is sitting under the cards of the session details panel, where its position and size are fixed. Hide the panel so the pane floats over a corner of the chat. Once it floats, hovering reveals a header that you drag to pick a different corner. For a new size, pull on whichever of its corners is closest to the chat's center. This behavior applies to a minimized pane, one reduced with the **Minimize** button.